The growth-pulse skill in Anthropic's small-business plugin gives Claude a model answer for months when revenue attribution, the link between a campaign and the sales it produced, is unavailable. The answer reports the campaign's spend, its leads and its cost per lead, explains why attribution is missing (in the example, the CRM isn't capturing source on closed deals) and proposes a fix, turning on source tracking, which would answer the question the following month.